Slow lookups worry the developer at a wine importer. His server compares each claude.ai attachment with a supplier database that sometimes stalls, and he needs to know what to return and how long he has.

In file checks, a beta feature for Claude Enterprise, Anthropic sends a request called a file frame to the organization's AI security server, and the upload waits. The server must answer within the **File verdict timeout (ms)** that the organization sets. With **Check files** and **Enforce verdicts** on, outside shadow mode and inside the rollout percentage, `allow` lets the file proceed as usual. A `deny` refuses that upload: Anthropic doesn't store the file or pass that upload to Claude.

If the server doesn't answer, the **Failure handling** setting determines what happens. He should choose the timeout and that setting with the database stalls in mind.